**The Widget tool badge in Claude for Government**

The **Widget tool** badge appears on certain tools in a Claude for Government connector's **Tool policy**. It marks a tool made for the connector's widgets, which are the interactive pages the connector shows in Claude Desktop. Switching on a tool with this badge makes Claude Desktop treat it like a tool that is not listed, meaning one with no organization rule that blocks it or makes it ask first.